**Project instructions for a repository with no CLAUDE.md**

A repository may lack `CLAUDE.md`, Claude Code's file of persistent instructions for Claude, and still hold markdown instructions written for AI coding agents. From v2.1.277 onward, Claude Code uses that file as the project instructions, provided it is the repository's `AGENTS.md`. Versions before v2.1.277 do not read it directly. Certain sessions can't read the file either, and the fix for those is to have a `CLAUDE.md` import `AGENTS.md`.